The report-only-systems rules in Anthropic's Claude for Financial Advisors plugin say that "A report run returns the report, not data you have read." They cover portfolio systems that run reports but return no structured holdings. When a run returns a link to the finished report, the rules tell Claude to hand that link to the advisor, saying what it is and the period it covers. Claude is never to fetch the link to extract figures, and never to treat having produced a report as having read its data.